**I want to kick off a refactor on the train and then pocket my phone. The repo's on GitHub. What should I use in the Claude app?**

Use a Claude Code cloud session. It runs on cloud infrastructure, which Anthropic manages by default, so it doesn't depend on your phone or your laptop. Your situation matches the two conditions it's meant for: the repository is hosted on GitHub, and the task needs to carry on after you put the phone away. You can reach cloud sessions from the **Code** tab of the Claude app for iOS or Android, provided you're signed in with a claude.ai account.